# Access request with approver's notes: a Managed Agents worker on Google Cloud

**Requester:** Search Infrastructure
**Platform:** Claude Models on Google Cloud (Anthropic managed)
**Purpose:** run a worker for a self-hosted environment in Claude Managed Agents (beta). The worker is the process on our side that claims sessions and executes their tools.
**Role requested:** `roles/claude.admin`, on the project we share with the Billing Tools team
**Planned worker:** `ant beta:worker`

**Approver's notes**

*Role: changed.* The worker needs `roles/claude.user` on the project. `roles/claude.admin` would function, but it adds organization-level access that the worker has no use for. I will grant `roles/claude.user`.

*Project: returned for a decision.* The worker's role reaches every workspace in the project, so in the shared project it would also cover the workspaces of Billing Tools. If the two teams are meant to have separate access, each needs its own project, and a separate project also means a separate Anthropic organization. Please confirm which arrangement you want.

*Worker: not viable as planned.* The pre-built workers do not support this platform. That covers `ant beta:worker` as well as the worker helpers in the Python, TypeScript and Go SDKs. You will write your own worker that calls the Environments Work endpoints directly (`https://platform.claude.com/docs/en/api/beta/environments/work.md`).

*Memory: check your design.* Memory stores are not supported on sessions in self-hosted environments on this platform. An agent that relies on one belongs in a `cloud` environment.

*For comparison.* Your group also has a worker planned for Claude Platform on AWS. The permission there is not a project role. Attach the managed policy `AnthropicSelfHostedEnvironmentAccess` to the worker's principal.